Sign first, then trade: a self-hosted Claude Managed Agents server follows that order to get an agent an OAuth access token. What it signs is a short-lived JSON Web Token identifying the agent; no user is identified by it. The exchange takes place at the authorization server in front of the MCP server being called. The signed JWT is named a workload authorization grant, and grants are in beta.